The Claude Cookbooks `model-check` command ends with instructions on reporting. After validating the Claude model references in a pull request's changed files, Claude is to provide clear, actionable feedback on any issues found. It must then post the findings as a comment on the pull request, using the GitHub CLI:

```bash
gh pr comment $PR_NUMBER --body "your findings"
```